**My Python service disables thinking on Claude Opus 5 purely to save tokens. How should that call look on Claude Opus 5.6?**

Swap the disabled setting for a lower effort level. Effort, set through `output_config`, determines how much Claude Opus 5.6 thinks, and it's your control now that thinking is always on. Your Claude Opus 5 call to the Messages API probably resembles this:

```python
client.messages.create(
    model="claude-opus-5",
    max_tokens=16000,
    thinking={"type": "disabled"},
    messages=[{"role": "user", "content": "..."}],
)
```

Here is the migrated version:

```python
client.messages.create(
    model="claude-opus-5-6",
    max_tokens=16000,
    output_config={"effort": "low"},
    messages=[{"role": "user", "content": "..."}],
)
```

This version omits `thinking`. Sending `thinking={"type": "adaptive"}` is equally acceptable. What you can't keep is the `"disabled"` type, which Claude Opus 5.6 answers with a 400 error.